**`VectorStoreIndex(objects=objects)` as the top-level retriever**

`VectorStoreIndex(objects=objects)` forms the top-level retriever in the Claude Cookbook recipe "Multi-document agents" (LlamaIndex, Python, published March 2, 2024). The `objects` list holds the `IndexNode` objects, each of which links to one document's ReAct agent. The index is then turned into a query engine:

```python
vector_index = VectorStoreIndex(
    objects=objects,
)
query_engine = vector_index.as_query_engine(similarity_top_k=1, verbose=True)
```

This `query_engine` chooses the agent that handles a query.